**Q: Say a Claude for Manufacturing skill has already calculated a control limit in code. Surely it's fine to do the last small division mentally?**

No, that exact move is ruled out. The `shared/computed-figures.md` file in Anthropic's Claude for Manufacturing plugin says a ratio comes from the same computation as its parts, and adds: "Do not compute a control limit in code and then divide by it in your head." The file's example figures block, the code-produced table listing each reported figure, includes a row for "Measured ÷ upper control limit" with the value 1.87, noted as "measured and limit both from the same computation." One failure the file cites is a summary claiming "3.1× the control limit" where the division gives 2.36.